A workspace administrator, Fatima, wants to know whether her company's tokens in Slack go to people asking questions or to Claude acting unprompted. On a Claude Enterprise plan, the legacy endpoint `GET /v1/organizations/analytics/usage_report` (API key with `read:analytics`) answers this when she adds `group_by[]=claude_tag_category`. The `claude_tag_category` field gives the spend category for Claude Tag, which is Claude in Slack:

- `engaged`: a person addressed Claude in a channel or thread
- `proactive`: Claude responded without being addressed
- `scheduled`: a scheduled routine ran
- `monitoring`: Claude watching a channel it was asked to monitor
- `dm`: direct messages with Claude

The field is null for usage that is not Claude Tag. New categories may be added over time, so her report should tolerate unknown values. New integrations should use `GET /v1/organizations/analytics/usage`.